**Q: Our office PCs sit behind a proxy and use a company root certificate. Did I have to enter those somewhere in the Claude Science desktop app for Windows?**

Usually not. On Windows, the Claude Science desktop app follows the proxy configured in Windows proxy settings, and it trusts corporate root certificates that are installed for the whole computer. As a result, most managed PCs need no Claude Science configuration to work on a corporate network.

Bear in mind that this is the old standalone app. It has closed, with access ending on December 16, 2026 (January 8, 2027 for Enterprise), and Claude Science is now in Claude.